An engineer at a recipe startup, Kofi, wants irrelevant search material kept away from Claude, and he has spent the morning hunting for a switch that turns such trimming on.

What he is looking for is dynamic filtering in the Messages API web search tool. With it, Claude runs code that filters search results so only relevant content reaches the context window. Kofi may not need a switch at all, because it is the default when two conditions hold together:

- The model is Claude 4.6 or later.
- The tool version is `web_search_20260209` or later.

The version is set by the `type` field of the tool's entry in `tools`:

```json
{"type": "web_search_20260209", "name": "web_search"}
```

So Kofi checks the model in his request and the `type` in his entry, copying the latter from the tool reference, which lists the current versions.